`CLAUDE_CODE_PROCESS_WRAPPER` wraps only processes that Claude Code's own binary starts, which leaves out some that another program starts. One is the relaunch performed when `--worktree` is combined with `--tmux`: the terminal multiplexer starts that pane. Another is the native-messaging host that Claude in Chrome registers: the browser starts it. Neither passes through the corporate launcher, even when the variable is set correctly on a supporting version (Claude Code v2.1.208 or later, on a platform other than Windows).